# How to pick an Anthropic TypeScript SDK version for a model plus refusal fallbacks

Use these steps when a TypeScript application calls a specific Claude model and needs a fallback when a request ends in a refusal.

**Step 1: find the release that added your model.**

| Model | SDK version | Date |
|---|---|---|
| `claude-opus-4-7` | 0.90.0 | 2026-04-16 |
| `claude-opus-4-8` | 0.100.0 | 2026-05-28 |
| `claude-mythos-5`, `claude-fable-5` | 0.103.0 | 2026-06-09 |
| `claude-sonnet-5` | 0.108.0 | 2026-06-30 |
| `claude-opus-5` | 0.115.0 | 2026-07-24 |

Applications still on Sonnet and Opus 4 should note that version 0.89.0 (2026-04-14) marked them as deprecated.

**Step 2: decide where the fallback runs.** Version 0.103.0 added support for server-side fallbacks on refusal. Some API providers do not support server-side fallbacks, and for those the same release added a client-side fallbacks middleware.

**Step 3: account for middleware.** The SDK client gained middleware support in 0.101.0 (2026-06-05), shortly before the fallbacks middleware shipped. Middleware authors received `ctx.logger` in 0.103.0.

**Step 4: check the later fallback additions.** Version 0.115.0 introduced a server-side fallbacks default option and expanded the client-side fallback credit token types.

**Step 5: review your stop reason handling.** One day earlier, on 2026-07-23, version 0.114.0 added the stop reason `model_context_window_exceeded`. Code that switches on stop reasons should have a case for it.

**Step 6: take the highest version.** An application on `claude-sonnet-5` with server-side fallbacks on refusal needs 0.108.0 or later. If it also uses the default option, the requirement rises to 0.115.0.